**Q: Code comments in anthropic-sdk-python: any limits?**

Two, according to REVIEW.md in the anthropics/anthropic-sdk-python repository, and reviewers report a breach of either one as Important, alongside functional bugs.

The first concerns content: a comment that restates the code is flagged. The second concerns length: a comment that runs past three lines is flagged when it sits on a symbol that is not public. A three-line comment on a private helper is within the limit, while a four-line comment on the same helper is over it. The three-line limit is stated only for non-public symbols, whereas the rule against restating the code carries no such condition.